**`fallback_has_prefill_claim` after a mid-stream block**

`fallback_has_prefill_claim: true` appears in `stop_details`, next to the fallback credit token, when a safety classifier blocks a Claude Fable 5 request in the middle of streaming output tokens. It tells the client that the follow-up Claude Opus 4.8 request may append Fable's partial output as an assistant prefill and continue from where Fable 5 stopped. Claude Opus 4.8 requests normally do not allow this.